# Decision Guide: `phone:read` or `phone:read:admin`?

Zoom's developer documentation is the origin of the Classic OAuth Scopes reference in the partner-built Zoom plugin, which lives in Anthropic's knowledge-work-plugins GitHub repository. An OAuth scope is a named permission with associated APIs. The reference describes `phone:read` as "View your phone information" and `phone:read:admin` as "View all users' phone information". Four checks help place a Zoom Phone app.

**If the app reads a user's texts and faxes, `phone:read` lists the APIs.** For SMS these are Get user's SMS sessions, List user's SMS sessions in descending order, Get SMS session details, Get SMS by message ID, Sync SMS by session ID and List user's opt statuses of phone numbers. For fax they are Get extension's fax logs and Download fax file.

**If it reads communications across the account, look to `phone:read:admin`.** Get account's SMS sessions, Get account's fax logs, Get account voicemails, Get account's call logs, Get account's call history, List call logs, Get call recordings and Get recording by call ID are listed there and not under `phone:read`.

**If it reads numbers or carrier connections, the admin scope applies again.** Examples are List phone numbers, Get a phone number, List ported numbers, Get ported numbers details, List peering phone numbers, List carrier peering phone numbers, List BYOC SIP trunks and List SIP groups.

**If it reads calling rules or policies, these are also admin reads.** Outbound calling countries and regions, and outbound calling exception rules, are readable at account, site, common area and user level. Account, group and user policy details are covered too.